**What the `@tool` decorator's definition contains**

A custom MCP tool written in Python for the Agent SDK needs four things: a unique identifier, a description that people can read, a schema to validate input against, and an async function that does the work and returns a dict. The schema is typed `type[T] | dict[str, Any]`, and the function is typed `Callable[[T], Awaitable[dict[str, Any]]]`. These live in the fields `name`, `description`, `input_schema` and `handler`, with `annotations` as an optional fifth. The dataclass holding them for tools created with `@tool` is `SdkMcpTool`.